**Checking availability before building a bookkeeping agent**

A developer at an accounting software company wants an agent that reconciles ledgers by running scripts on the company's own servers. Before she plans the sprint, she needs to know how mature the option is and whether it works where her team already buys access to Claude.

The fit is Claude Managed Agents with self-hosted sandboxes. In this setup, she deploys a worker, which is a process on her own hosts that claims sessions from a queue so that their tool calls get run.

Self-hosted sandbox workers are in beta, and the beta header is `managed-agents-2026-04-01`. Two platforms list the feature as supported: the Claude API and Claude Platform on AWS. It has beta status on both. If her company reaches Claude through Claude Platform on AWS, she can build there, and her project plan should record the dependency as a beta one.